**Q: A tester typed "what's blocking the release?" and Claude went off to our Jira MCP tool, though nobody said Jira. Bug?**

That's expected. When a Jira server is attached through the MCP connector, the beta Messages API feature for remote Model Context Protocol servers, supported models such as `claude-sonnet-5-6` call a tool if the request maps to its described capability. The match may be explicit, as in "search Jira for open bugs", or implicit, as in your tester's question. The service's name doesn't have to appear.

If you want Claude to be more or less eager, use the system prompt, which lets you steer how readily it calls MCP tools.